A help-desk product wants to send system-level instructions into running sessions on its self-hosted Claude Managed Agents server. The developer plans to switch the capability on, try it, and switch it off if anything breaks.

The switch is `system_message_supported`, a field of a model's entry in `models.settings`, the settings-file map that changes the server's model catalog. It determines whether sessions on that model accept `system.message` events.

Trial and error is unsafe here. If the inference provider refuses a message with the `system` role, each later turn fails in any session that received the event. Changing the field back to `false` does not repair those sessions. The developer should first confirm that the provider accepts a `system` role message on this particular model, and only then set `true`.